**Q: I've been doing books for years and assumed QuickBooks Payroll was the second-best option in payroll-prep, there for people without Gusto. Is it?**

No. The payroll-prep skill in Anthropic's small-business plugin calls QuickBooks Payroll a first-class source, not a fallback. It carries the full employee roster with pay type, rate and frequency, employment status, and PTO (paid time off) policy balances. It also holds the pay schedule and its frequency, plus the last completed run with per-employee gross pay, hours and tax lines. Where hours came from a timesheet, the record says so, and the skill's anomaly checks need that information.